A drug discovery scientist tries to chart where her project could branch and finds a single straight line. A colleague has a different trouble: every setback he can imagine would end his project outright.

The Skill 9 Meta-Framework in the scientific-problem-selection skill of Anthropic's Bio-Research plugin treats both as red flags from Skills 5-6, which cover decision tree planning and adversity preparation. Having no clear decision points means returning to Skill 4, parameter strategy, because the project needs more flexibility. Having every failure mode be existential means returning to Skill 2, risk assessment, because the project is too risky.

She therefore revisits which parameters she fixed and which she left floating. He goes back to his risk analysis. Neither of these two flags points to Skill 1.